Grace builds a sales-reporting agent for a furniture retailer. Her `get_orders` tool returns cancelled orders alongside completed ones, and only completed orders should count toward revenue. So far, that rule lives only in her head.

The tool's `description` in the Claude API tool definition is a place to write it down. The Claude Cookbook tutorial on Programmatic Tool Calling (November 24, 2025, Python, `claude-sonnet-4-6`) spells out valid values and business rules this way. The `get_team_members` description lists the available departments: engineering, sales and marketing. The `get_expenses` description names the categories ('travel', 'lodging', 'meals', 'software', 'equipment', 'conference', 'office' and 'internet') and states the counting rule:

```
IMPORTANT: Only expenses with status='approved' should be counted toward budget limits.
```

Grace can follow the pattern by listing her order statuses and stating which ones count.